An administrator who wants MCP tool approvals to last for a single call or a single session, with no persistent "Always allow" choice, has a switch for that in Claude Desktop on 3P, the third-party deployment of the app. The persistent options are offered unless someone turns them off, because the boolean's default is `true`. The switch, present since 1.24012.9 and labeled "Allow persistent tool approvals", is the managed-configuration key `mcpPersistentAlwaysAllowEnabled`, and `false` is the value that removes those options.